**I'm a bioinformatician and I'm in code all day, so Claude Code must be my tool rather than Claude Science. Correct?**

Not necessarily, because the choice turns on what you are producing. Anthropic's Claude Science product guide states the rule this way: "Use Claude Code when the output is software that ships to other teams; reach for Claude Science when the output is an analysis, a figure, or a result." Claude Code is Anthropic's command-line interface for software engineering teams, while Claude Science is its application for the digital steps of research. An internal tool that other groups will use points to Claude Code. A figure for your own study points to Claude Science.